**Reading the `tunnel-client` log after startup**

The `tunnel-client` log shows whether a Docker Compose stack for a Claude Enterprise MCP tunnel has connected. Filter it for two phrases:

```bash
docker compose logs tunnel-client | grep -E "relay authenticated|at capacity"
```

Lines with `relay authenticated` mean that Anthropic accepted the connect token, and they should list your route names. No line with `at capacity` should be present. This check has a limit: it doesn't establish that the domain and the certificate are correct, which only a real tool call through the tunnel can prove.